A call to a Claude Mythos model that fails with HTTP 404 `not_found_error` may point to missing access to the model, or to missing data retention. The account team can confirm access, and that confirmation should come before retention is enabled. For other Claude models the retention problem states itself plainly, as a 400 `invalid_request_error` saying "In order to access this model, your organization or workspace must have data retention enabled." Both responses can be the Claude API's data-retention-required error.